A good-fact section is section II of the outline template in `/deposition-prep`, a skill in the litigation-legal plugin of Anthropic's claude-for-legal repository. Its goal is to establish a fact for use at summary judgment or trial. It lists documents by Bates number (the document's record identifier), description and why each matters, then sets out closed questions that build to the admission.

```markdown
## II. [Good fact topic]

**Goal:** Establish [fact] for use at summary judgment / trial.

**Documents:**
- [Bates] — [description] — [why it matters]

**Questions:**
[The sequence. Each question closed. Build to the admission.]
```